Questions such as which values are being watched, or what changed since a given date or over a period, concern Grasp company monitors. So do requests to summarize monitor updates and to start or stop a recurring monitor. In the Grasp plugin listed in the Claude marketplace, all of these go to the skill named monitoring.